An online retailer's dashboard ranks claude.ai projects by monthly cost. One familiar project now seems to appear twice, under different identifiers, and the developer is about to delete one line as a duplicate.

An upgrade may explain it. When a project has been upgraded to the new projects experience, Usage and Cost Analytics API reports by project can list it under two IDs, which gives it two rows. The dashboard should therefore avoid assuming one row per project, and the developer should consider both rows when ranking or charging back.

To see which project an ID belongs to, look it up in the Claude Enterprise Analytics API with the same Analytics API key. Get Project Usage handles IDs starting with `chan_`, the prefix for the new projects experience, and Get Chat Project Usage handles `claude_proj_` IDs. Grouping by project is in beta, for Claude Enterprise organizations with access to project tags.